**`"fileCheckpointingEnabled": false` in Claude Code**

Setting `fileCheckpointingEnabled` to `false` in a Claude Code settings file stops the snapshots that Claude Code normally takes of files Claude edits. The effect applies to interactive terminal sessions. With no snapshots to draw on, the `/rewind` command can't restore files in those sessions. For the VS Code extension's chat panel or the desktop app's Code tab, use the `CLAUDE_CODE_DISABLE_FILE_CHECKPOINTING` environment variable instead of this key.

```json
{
  "fileCheckpointingEnabled": false
}
```